`User`, `Project`, `Local`, `Managed` and `Any file` are scopes attached to Claude Code settings keys, and each one names the files a key can go in. `User` refers to `~/.claude/settings.json`. `Project` refers to `.claude/settings.json`, and `Local` to `.claude/settings.local.json`. `Managed` covers the settings that your organization deploys. A key marked `Any file` is allowed in all four of those places.